The Helium 10 plugin for Claude has tools for listings, competitors and profiles. Its listing tools include `compare_listings`, `get_listing_details` and `get_listing_score`. The tool list on its Claude marketplace page also names `get_competitor_overview` and `get_brand_seller_profiles`. Extracting insights from listings is one of the uses that page describes, and access depends on an active Helium 10 Diamond plan.